Timeouts, connection errors, and responses with status 408, 409, 429, or 500 and higher are the failures that Claude API SDKs normally retry. For certain create methods, the Go SDK retries under a narrower set of conditions. This list is only the fallback rule. A response can carry an explicit `true` or `false` instruction that takes priority, so a 500 marked `false` is not repeated. The header holding that instruction is `x-should-retry`.